Permanent deletion of object versions under `media/` is handled by a dedicated IAM role when an Amazon S3 bucket serves as customer-owned storage for Enterprise Frontier Safeguards, which is in beta. Apart from those deletions, the role only lists `media/`, and it is granted no permissions at all on the KMS key that encrypts the bucket. You can find it by its name, `anthropic-efs-<RoleDigest>-media-erasure`, where `RoleDigest` is the 20-character value specific to your setup.